A product designer maintains a component library and shares a drive with analysts who file industry reports and competitor studies. When the company sets out to work out its writing voice from its files, he asks whether his material matters at all.

It matters a little. In the discover-brand source ranking of Tribe AI's Brand Voice plugin for Claude Cowork, this kind of material is CONTEXTUAL: background information that informs the brand but doesn't define it directly. Its trust weight is 0.3, against 1.0 for official brand documentation. The signals are design files without explicit brand guidelines, competitor analysis documents, industry reports and product documentation. Examples include a Figma component library that is visual only, a "Competitive Landscape Q3 2024" document and product feature specifications. His library falls here as long as it contains no explicit brand guidelines.